So that people can take over sessions and collaborate, each pull request from Ramp's background agent has a virtual machine of its own that stays up for a little while. CTO Rahul Sengottuvelu described the setup to Boris Cherny, for Anthropic's Office Hours series, as all link-based and all multiplayer. When people are tempted to return to local development, Ramp tries to add whichever tool, repository or dependency would let them keep working in the background, an effort he said is not fully finished. The agent receiving those additions is Inspect.